Beekeepers using a hive-health adviser often type a follow-up right after it has pulled weather data through a tool. The adviser runs on Claude Haiku 5.5 with thinking enabled, and its developer, remembering cache losses on Claude Haiku 4.5, is sketching a workaround for those follow-ups.

None is needed. Claude Haiku 5.5 preserves previous-turn thinking blocks (the reasoning from earlier replies) by default. A regular user message, meaning one that isn't a tool result, leaves the Claude API's messages cache valid when sent with thinking enabled.

The same default holds on Claude Opus 4.5 and later, including Opus 5.6, Sonnet 4.6 and later, Fable 5, 5.1 and 5.2, Mythos 5, 5.1 and 5.2, and Mythos Preview. Earlier Opus and Sonnet models and Haiku models through 4.5 strip those blocks.

The adviser should pass thinking blocks back unchanged and keep thinking on throughout, since toggling it invalidates the messages cache on all models.